**I see `noncurrent_days = 3` on `slab/` and `media/` in the EFS setup. So everything retained there is gone after three days?**

That reading is mistaken. In a Claude Platform Enterprise Frontier Safeguards (EFS) S3 bucket, those rules touch only noncurrent versions:

```hcl
filter {
  prefix = "slab/"
}
noncurrent_version_expiration {
  noncurrent_days = 3
}
```

With no `expiration` block, current objects under `slab/`, `media/`, `safeguards-data/slab/` and `safeguards-data/media/` have no lifecycle expiry, so these rules don't age out retained data. Inventory reports are treated differently: files under `inventory/` and `safeguards-data/inventory/` expire after 14 days, and their noncurrent versions go 3 days later.